Firmware checks for a smart thermostat run on a bench machine, and the outcome is a single sentence: "All 42 tests passed." An engineer tries to assign that string straight to the reply's content field, and the Go compiler objects.

In Anthropic's Go SDK, the `Content` of a Managed Agents custom tool result is a slice of unions, so plain text has to be wrapped in a text block. Each element is an `anthropic.BetaManagedAgentsUserCustomToolResultEventParamsContentUnion`, and its `OfText` variant points to an `anthropic.BetaManagedAgentsTextBlockParam` whose `Text` field holds the string.

```go
params := &anthropic.BetaManagedAgentsUserCustomToolResultEventParams{
    CustomToolUseID: "sevt_abc123",
    Content: []anthropic.BetaManagedAgentsUserCustomToolResultEventParamsContentUnion{{
        OfText: &anthropic.BetaManagedAgentsTextBlockParam{Text: "All 42 tests passed."},
    }},
}
```

`CustomToolUseID` is the ID of the `agent.custom_tool_use` event being answered. The value is sent as `OfUserCustomToolResult` with the beta method `client.Beta.Sessions.Events.Send`. The bench machine checks `evaluated_permission` before it starts: `ask` requires confirmation first, and `deny` means no run and no reply.